Multi-agent orchestration is a capability of Claude Managed Agents. It spans three subjects: composition patterns for putting agents together, sub-agent invocation, and result handoff. The agent is one of four architectural pieces of the product, next to sessions, environments and vaults, and multi-agent orchestration is the feature that deals with more than one agent at work.